**Giving a Claude Code plugin a language server for Go files**

To have a Claude Code plugin start a language server for files ending in `.go`, the manifest needs a server name, the binary to launch, and a mapping from the extension to an LSP language ID. With `gopls` as the binary and `serve` passed as a separate argument, the whole definition fits in one entry of `.claude-plugin/plugin.json`, written inline under the `lspServers` key:

```json
"lspServers": { "go": { "command": "gopls", "args": ["serve"], "extensionToLanguage": { ".go": "go" } } }
```